On-demand compaction and threshold compaction are both supported on Claude Platform, and they differ in who picks the moment of summarization. Compaction means replacing older conversation context with a summary. Under on-demand compaction, the developer decides when that summary is written. Under threshold compaction, a beta feature, the developer sets a token threshold and the API writes the summary automatically, partway through a request, once input tokens reach it.